**No more "Connection closed while thinking" on a mid-thinking drop**

"Connection closed while thinking" was the message Claude Code users saw when the API connection dropped mid-thinking; that situation now leads to an automatic retry. Long paragraphs used to stay hidden until the first line break, and they now show up one line at a time as they stream. Both improvements, along with an upgrade of the bundled Bun runtime to 1.4, shipped in Claude Code version 2.1.181.